**Giving mocked MCP tools their real schemas in a Claude Code plugin eval**

By default, a tool mocked for `claude plugin eval` is described with a permissive placeholder rather than the description and input schema that the actual MCP server publishes. To make the mocks match production, capture the real server's `tools/list` response and save it next to the `<tool>.md` mock files for that server. Claude Code (v2.1.269 or later) looks for this optional file at `mocks/<server>/_tools.json`.

```text
mocks/<server>/_tools.json
```